**Verifying that HIPAA is enabled for Claude Enterprise**

A single visual indicator shows whether a Claude Enterprise organization is set up to process protected health information (PHI) in accordance with HIPAA, and its absence means the organization isn't enabled. It doesn't establish Business Associate Agreement (BAA) coverage for Cowork or Claude Code. Their local modes (Cowork in Claude Desktop; Claude Code in the terminal and Desktop's Code tab) need a separate HIPAA configuration applied by the Primary Owner. The indicator to look for is the checkmark in the HIPAA Compliance section of organization settings.